**Q: I assumed Claude Academy's tutorial on the 4 Ds of AI fluency behavioral indicators was just a list of behavior names. Does it have anything I could actually use on the job?**

It offers more than names. Claude Academy built that tutorial as a quick reference, and it does two things. First, it helps you understand what each AI fluency behavior looks like. Second, it sets those behaviors alongside specific tactics that you can try in your day-to-day work. The behaviors it covers are the ones cited in the Anthropic Education Report: The AI Fluency Index. If you want something practical, look up a behavior, see how it appears, and pick a tactic to test during your regular tasks.